**We're winding down EFS on one bucket. What happens to the data once Anthropic's roles are gone, and is it reversible?**

Read "Stop using your bucket" in Anthropic's Enterprise Frontier Safeguards (EFS) documentation first. Then remove only the seven roles and their policies, with the region and values you applied with, adding `user_profile_id` if you used it:

```bash
AWS_REGION=us-east-1 terraform destroy "-target=aws_iam_role.anthropic" \
  "-target=aws_iam_role.transcripts_and_review" \
  -var "bucket_name=<bucket name>" -var "organization_id=<organization id>" \
  -var "region=us-east-1"
```

Terraform's `-target` warnings are expected. The bucket, lifecycle rules and KMS key stay, so transcripts and review files still expire, while retained data stays until you delete it. A later `terraform apply` with the same values recreates the roles.